**`.mcp.json` holds commands, so review it like code**

`.mcp.json` is the file in a project's root folder where Claude Code saves MCP servers added at project scope, the scope shared with everyone who clones the repository. Each entry records the command that starts an MCP server, and Claude Code runs that command on your computer when you start a session in the project. An edit to the file therefore changes what runs on your machine. Review each change to `.mcp.json` as carefully as you review code.